Within about a minute of a credential's removal from a Bundle, Claude Tag no longer sends it, and the host access that it provided is deleted with it. Two cautions apply: the removal is irreversible, and the secret is not revoked at the service by this action. The call that removes the credential in Anthropic's beta organization API is `DELETE /v1/organizations/claude_tag/bundles/{bundle_id}/credentials/{credential_id}`, named Delete Bundle Credential.